**Q: Curious about Outlook. When I click to drop Claude's draft into an email, does the add-in record something about that draft?**

It records a few traits of the draft's form. In Outlook, when you press the button that opens or inserts an email draft Claude wrote, and that draft isn't already saved in the mailbox, the metrics that Claude for M365 sends to Anthropic include four things about it:

- the size of the draft's HTML, given as one of five ranges
- whether the draft has a table
- whether it has a bulleted or numbered list
- whether the add-in changed how the draft's lines are written to fit Outlook's size limit

The condition matters: these four values are tied to drafts not yet saved in the mailbox.